**Q: Why does srt have a ripgrep setting, and what can I change with it?**

On Linux, Anthropic Sandbox Runtime (`srt`) invokes ripgrep for its deny-path scan, and the Linux-only `ripgrep` option sets how that invocation is made. The default value is:

```json
{ "command": "rg" }
```

Two further keys adjust the call. Whatever you put in `args` is passed before srt's own arguments. The `argv0` key overrides `argv[0]`, which is for the case where ripgrep is reached through a multicall binary.